**Q: To see one person's Claude-in-Slack tokens, I put their claude.ai user ID into `claude_tag_user_ids[]`, right?**

That is the wrong kind of ID. On the legacy Claude Enterprise endpoint `GET /v1/organizations/analytics/usage_report`, the `claude_tag_user_ids[]` filter takes Slack user IDs, such as `U0123ABCDEF`, not claude.ai user IDs:

```
GET /v1/organizations/analytics/usage_report?starting_at=2026-03-01T00:00:00Z&claude_tag_user_ids[]=U0123ABCDEF
```

The filter selects Claude Tag (Claude in Slack) usage that is attributed to the listed Slack users. Two kinds of usage never match it: usage that is not Claude Tag, and Claude Tag usage that is not attributed to a single user. If you list several Slack users and want separate values for each one, add `group_by[]=claude_tag_user_id`.